**`external_storage.activate` in the Admin API (Python)**

The `activate` call asks Anthropic to check an Amazon S3 bucket set up for Enterprise Frontier Safeguards (EFS, in beta) customer-owned storage. It takes the ID of an External Storage, which is Anthropic's record of your bucket, and the request has no body.

```python
client = anthropic.Anthropic()

storage = client.beta.organization.external_storage.activate(
    "estrg_01SDCCSbTxrXDpWc1phhtcfK"
)

print(f"status: {storage.status.type}")
```

While the request runs, Anthropic checks the bucket, its KMS key, and the roles for Sealed Safety Data. When every check passes, `storage.status.type` becomes `available`, and the bucket is ready to attach to a workspace.